A plain `{"type": "object"}` property can replace a recursive `$ref` in a custom tool's `input_schema`, with its `description` explaining the expected shape. This removes the reference cycle, so the tool can be enabled for programmatic tool calling, the Claude API feature (`code_execution_20260120` or later) in which Claude's code calls your tools. The alternative is to unroll the recursion to a fixed depth and describe deeper nesting in the innermost level's `description`.

```json
{
  "type": "object",
  "properties": {
    "name": { "type": "string" },
    "child": {
      "type": "object",
      "description": "Same shape as the parent: a name string and an optional child object."
    }
  }
}
```